# Troubleshooting: Hooks and the Claude Code CLI

**Symptom: Setup hooks don't run with `--init` or `--maintenance`.**
Check for `-p`. Both flags work only in print mode, the mode that runs a query and exits. `--init` runs the Setup hooks with the `init` matcher before the session, and `--maintenance` runs those with the `maintenance` matcher.

```bash
claude -p --init "query"
claude -p --maintenance "query"
```

**Symptom: `claude --init-only` quits before any conversation.**
This is the intended result. The flag runs Setup and `SessionStart` hooks and then exits.

**Symptom: the stream shows `SessionStart` and `Setup` events but no other hook activity.**
Those two are always included. For other hook lifecycle events, pass `--include-hook-events`, which requires `--output-format stream-json`.

```bash
claude -p --output-format stream-json --verbose --include-hook-events "query"
```

**Symptom: the flag is set, yet `hook_started` never arrives for a `SessionEnd` hook.**
Some hook events never produce `hook_started`, even with `--include-hook-events`. `Notification`, `SessionEnd`, `PreCompact` and `PostCompact` are examples. Two other signals remain for such events:

- `hook_progress` is emitted while a command hook that runs for more than a second produces output.
- `hook_response` is emitted only when a hook that runs in the background finishes.

A parser that waits for `hook_started` before it accepts anything about a `PreCompact` hook is waiting for an event that Claude Code will not send.